**Planning to pair Claude Mythos 5.1 with resumption tokens on Claude Platform on AWS. Anything I should check first?**

Check the model, because Claude Platform on AWS lists no Claude Mythos model for Resumable Messages. This beta feature of the Messages API pauses a long turn and returns a resumption token that lets a later request continue it. On Claude Platform on AWS it covers three Fable models (Claude Fable 5.2, Claude Fable 5.1, Claude Fable 5), four Opus models (Claude Opus 5.6, Claude Opus 5.5, Claude Opus 5, Claude Opus 4.8), three Sonnet models (Claude Sonnet 5.6, Claude Sonnet 5.5, Claude Sonnet 5) and Claude Haiku 5.5.

Claude Mythos 5.1 is listed for both Amazon Bedrock offerings, outside AWS GovCloud and, on bedrock-runtime, through InvokeModel only.